A podcast show-notes generator written with the Python SDK reads its answer from `response.content[1].text`, because in testing a reasoning block always came first. In production on Claude Opus 5.6 (`claude-opus-5-6`), the code crashes on some short episodes, where the list has a single item.

The position of the answer isn't fixed. When thinking is on, a Messages API response from the Claude API can include `thinking` content blocks before its `text` blocks. Claude Opus 5.6 uses adaptive thinking, in which Claude determines when and how much to think. It can skip thinking for a request that doesn't need it, and that response has no `thinking` block.

The generator should select blocks by `type`:

```python
import anthropic

response = anthropic.Anthropic().messages.create(
    model="claude-opus-5-6",
    max_tokens=16000,
    messages=[{"role": "user", "content": "Title an episode about bees."}],
)
print(next(block.text for block in response.content if block.type == "text"))
```

This finds the first `text` block whether or not thinking came before it.